A bedtime-story app shows each tale on screen as Claude Opus 5.5 writes it. After paying for quicker generation with `speed: "fast"`, the developer looks at a dashboard that records only the delay before the first word appears. The number has not moved, and he suspects the setting is broken.

The dashboard is measuring the wrong thing. That setting turns on fast mode, whose benefit applies to output tokens per second (OTPS), the rate at which text is produced. It does not apply to time to first token (TTFT), the pause before output begins. The OTPS gain is up to 2.5x compared with standard speed.

Fast mode is compatible with streaming messages, and streaming is where the OTPS gain is most visible. To judge it, the developer should measure how quickly a story fills in after it starts.